`WORKFLOW_TOOL` pairs a long `description` with a small `input_schema`. It defines `Workflow`, the custom fan-out tool in Anthropic's orchestration mode example (Claude API, Python SDK, `claude-opus-5-6`). The description opens with a purpose statement and continues with four labeled sections: Opt-in, Quality patterns, Granularity and Standing consent. The schema has one required property:

```python
"input_schema": {
    "type": "object",
    "properties": {
        "subtasks": {
            "type": "array",
            "items": {"type": "string"},
            "description": "Independent subtask prompts to run as parallel agents",
        }
    },
    "required": ["subtasks"],
},
```